**Platform guide: one Create a Credential request, three places to send it**

Create a Credential adds a credential to a vault in the Managed Agents beta. The curl requests for the Claude API, Claude Platform on AWS and Google Cloud (Anthropic managed) share one JSON body and these headers:

```
Content-Type: application/json
anthropic-version: 2026-10-21
anthropic-beta: managed-agents-2026-04-01
```

The platform decides the URL, the authentication and how the workspace is identified.

**If you call the Claude API directly**, POST to `https://api.anthropic.com/v1/vaults/$VAULT_ID/credentials` with `Authorization: Bearer $ANTHROPIC_API_KEY`.

**If you use Claude Platform on AWS**, the AWS region is built into the host: `https://aws-external-anthropic.$AWS_REGION.api.aws/v1/vaults/$VAULT_ID/credentials`. No Anthropic API key appears in the request. AWS SigV4 signing authenticates it, and the last header below selects the workspace:

```bash
--aws-sigv4 "aws:amz:$AWS_REGION:aws-external-anthropic" \
--user "$AWS_ACCESS_KEY_ID:$AWS_SECRET_ACCESS_KEY" \
-H "x-amz-security-token: $AWS_SESSION_TOKEN" \
-H "anthropic-workspace-id: $ANTHROPIC_AWS_WORKSPACE_ID"
```

**If you use Google Cloud (Anthropic managed)**, the workspace moves into the URL next to the project, and the usual API path follows `/invoke`:

```
https://claude.googleapis.com/v1/projects/$ANTHROPIC_GOOGLE_CLOUD_PROJECT/locations/global/workspaces/$ANTHROPIC_GOOGLE_CLOUD_WORKSPACE_ID/invoke/v1/vaults/$VAULT_ID/credentials
```

Authentication there relies on Google application default credentials, passed as `Authorization: Bearer $(gcloud auth application-default print-access-token)`.

| Platform | Authentication | Workspace in the example request |
|---|---|---|
| Claude API | Anthropic API key as bearer | Not given |
| Claude Platform on AWS | AWS SigV4 signing | `anthropic-workspace-id` header |
| Google Cloud (Anthropic managed) | Google access token as bearer | URL path segment |